Aiyana wrote a code-search server for the Model Context Protocol (MCP). It asks the client which locations it should work in, caches the answer, and refreshes the cache when told the list changed. Moving to the stateless design, she finds both mechanisms gone.

Those locations are the client's roots. SEP-2575, the Final MCP proposal created 2025-06-18, removes `roots/list` as a top-level server-to-client RPC. A server that needs the client's roots MUST request them through the MRTR `ListRootsRequest` mechanism described in SEP-2322. MRTR is how server-initiated requests are made in this design, scoped to a specific client request.

The proposal also removes `notifications/roots/list_changed`, because roots fetched on demand via MRTR need no change notification. Aiyana deletes her change listener and requests roots while handling the search that needs them. SEP-2575 is historical; the current MCP specification is authoritative.